**Estimating later-turn input across two Claude models**

A team forecasting the cost of long Claude API conversations on both `claude-opus-5-5` and `claude-sonnet-4-6` shouldn't assume that earlier reasoning adds the same input on each. Reasoning from a past turn is charged as input only while it remains in the context, and whether it remains is a per-model matter. The units involved are thinking blocks, and Claude models differ in which thinking blocks from previous turns they keep. Each forecast therefore needs the retention behavior of its own model.